**Worked example: clearing three blockers before a Claude Code watch starts**

Dana's pull request is open, and she types `/steward origin/develop` in Claude Code so that Claude will keep working on it, which is called a watch. No watch starts.

*Blocker one: permission mode.* Her session is in `bypassPermissions` mode, which keeps a watch from starting. She switches to another permission mode, avoiding plan mode, which isn't a valid choice here.

*Blocker two: a `PATH` entry.* The next message reads `entry 2 of 9 on your PATH is empty (a stray colon)`. An entry flagged this way has to be taken out of `PATH` or written as a full path. Dana edits `PATH` in her shell's profile and also checks every `env` block in her Claude Code settings that sets `PATH`. On Windows, she would edit the environment variables, and on native Windows she would also delete the line that adds the entry, such as `./node_modules/.bin`, from any hook, `~/.bashrc`, or `~/.bash_profile`. She quits Claude Code and opens a new terminal.

*Blocker three: a folder inside the checkout.* Out of habit she activates the Python virtual environment stored in the checkout. That puts a checkout folder on `PATH`, which also blocks a watch, as can starting `claude` through `npx` or a package script. She fixes it in the shell:

```
deactivate
claude
```

*Restarting.* No message told her to run `/ship` again, and the pull request exists, so she types `/steward origin/develop`, repeating the base branch. The watch starts with no second review. Had the message said to run `/ship` again, or had her GitHub branch lacked a pull request, `/ship` would have been the command.